Some tool calls arrive with no note in front of them, and others with a brief remark in a text block where a thinking block was expected. Both happen on the Claude Messages API with supported models such as `claude-sonnet-5-5`, so rendering code needs a path for each. A system prompt like "Before each tool call, say what you found and what comes next." asks for a note ahead of every call, though it is no guarantee. The notes are progress updates, displayed through the beta setting `thinking.display: "updates"` with `thinking-display-updates-2026-08-18`.